The agent and the session are separate objects in Claude Managed Agents, and each has its own job. The agent holds three settings: `model`, `system` (the system prompt) and `tools`. The session does not carry them. It references the agent and provisions the sandbox. In the Python SDK, both objects are created under the `client.beta` namespace:

```python
agent = client.beta.agents.create(
    name="MongoDB Atlas fraud reviewer", model=MODEL, system=SYSTEM, tools=TOOLS
)
session = client.beta.sessions.create(
    agent={"type": "agent", "id": agent.id, "version": agent.version},
    environment_id=environment.id,
    title="Fraud review",
)
```